# How to get a draft fix from a Slack bug thread with Claude Tag

Use these steps when a bug report with reproduction steps is sitting in Slack and no engineer is free to take it. The outcome is a draft pull request containing the fix, linked to the thread.

**1. Confirm the channel can reach your code.** A connection gives Claude access to an outside system from a Slack channel. Bug fixing with Claude Tag needs a code connection, for example GitHub, since reading the repository and opening draft pull requests both go through it. Ask Claude what the channel has:

```text
@Claude what can you access from this channel?
```

**2. Fill the gap if there is one.** When the code connection is absent from the answer, ask an admin, who can add a connection that the channel is missing.

**3. Identify the repository.** Decide which repository holds the bug, and write its name into the request. Naming it gets it cloned before work starts. The example below uses `acme/data-pipeline`.

**4. Paste the prompt in the bug's thread.**

```text
@Claude in acme/data-pipeline, reproduce the bug in this thread, fix it, and open a draft PR. Done means CI is green and the PR links back here.
```

Replace the repository name with your own and keep the rest of the shape: reproduce, fix, open a draft, and meet the stated finish line.

**5. Follow along in the thread.** Claude posts its progress there, and the draft pull request is delivered there as well.